**Q: What's the difference between the four "audience_" error codes on MCP managed auth failures?**

All four are `error_subtype` reason codes for refused identity assertions under Claude-issued auth, where Claude issues the assertion. They appear on the Compliance API's `mcp_server_managed_auth_token_exchanged` activity and concern the MCP server's authorization server:

- "audience_not_pinned": no authorization server is confirmed for the MCP server, for example because the server's URL was changed. See `authorization_server_issuer` on the `mcp_server_managed_auth_updated` activity.
- "audience_changed": the authorization server's issuer identifier is no longer the confirmed one.
- "audience_invalid": Claude does not issue assertions for that issuer identifier, for example because it is not a plain https URL on a public host name.
- "audience_anthropic_host": the issuer identifier is on a host that Anthropic controls.

Treat any unrecognized code as a generic failure, since values may be added.